**Reserved marketplace names in Claude Code**

Reserved marketplace names are plugin marketplace names that Claude Code keeps back and refuses to register. Adding a marketplace under one gives `Cannot add marketplace "<name>": Claude Code reserves this name and cannot register a marketplace under it`. A variant spelling is rejected too, with `"<name>" is another spelling of "<reserved>", a reserved marketplace name`. Names that pose as an official marketplace trigger `Marketplace name impersonates an official Anthropic/Claude marketplace`.